**Q: Our Claude Opus 5.5 calls succeed, but I suspect we're rewriting history under the thinking blocks. Is there a way to see mismatches when no error comes back?**

Send the beta header `thinking-binding-controls-2026-08-01` by itself, leaving `prefix_mismatch_behavior` unset. If a request fails the Claude API's preserved-thinking check (a replayed `thinking` block no longer matches the `system`, `tools` and `messages` that preceded it) but gets no error, the response reports one `thinking_mismatch_allowed` entry for each block that failed. This helps on Claude Fable 5.1, Claude Opus 5.5, Claude Sonnet 5.5 and Claude Haiku 5.5, where a failing request with the field unset might or might not get a 400. Those entries show your code edited something already sent.